`client.userProfiles` is the part of the Claude API TypeScript SDK that manages user profiles, and it belongs to the non-beta namespace. It offers `client.userProfiles.create(...)` to make a profile, `client.userProfiles.retrieve(id)` to fetch one by id, and `client.userProfiles.list()` to list them. The profile id that comes back is sent on `client.messages.create` as the `user_profile_id` parameter.

```typescript
// profileId holds the id returned for a user profile
const response = await client.messages.create({
  model: "claude-opus-5-6",
  max_tokens: 16000,
  user_profile_id: profileId,
  messages: [{ role: "user", content: "What is the capital of France?" }],
});
```